The founder of a solar installation firm wants a count of her open opportunities and then one record changed. She does not want a lookup to alter anything.

Anthropic's small-business plugin describes Salesforce access through the Headless 360 server, which the owner adds as a custom connector with a per-org address. Four tools form one flow every time. `discover` takes the goal in plain words and returns ranked operations. `describe` shows the parameters of the chosen operation, to be read before calling. `dispatch_readonly` runs any read, whether a count, a SOQL query or a search, so her count goes there. `dispatch` is only for the write she approved, and it enforces the signed-in user's access. The plugin tells Claude never to `dispatch` a read and never to `dispatch` an operation it did not `describe`. There is no delete.